A well-defined list of user intent categories is crucial for accurate support ticket classification with Claude. An intent category is a label for what the customer is trying to get done, such as account management or feedback. The link between the list and the results is directly proportional: the better a system's categories are defined, the more effectively Claude is able to route tickets within that system.